**Briefing: the SageMaker AI plugin in the Claude plugin marketplace**

SageMaker AI is a plugin listed in the Claude plugin marketplace on claude.com, at https://claude.com/marketplace/plugins/sagemaker-ai. It shares most of its name with Amazon SageMaker AI, the subject that its listing says it covers.

The listing describes the plugin in one sentence: "Build, train, and deploy AI models with deep AWS AI/ML expertise brought directly into your coding assistants, covering the surface area of Amazon SageMaker AI." AWS stands for Amazon Web Services, and AI/ML stands for artificial intelligence and machine learning.

That sentence makes four claims, all of them the listing's own:

- **The work.** Three activities are named: building AI models, training them and deploying them.
- **The contribution.** The plugin supplies what the listing calls deep AWS AI/ML expertise.
- **The place.** This expertise is brought directly into the user's coding assistants.
- **The scope.** Coverage is described as the surface area of Amazon SageMaker AI.

Besides the description, the marketplace page has an "Install in" entry, a link for viewing the plugin's source, and an install count. The count shown on the listing was 1,469 installs.